Checking feature parity before leaving Claude Sonnet 4.6 turned up one gap in the Sonnet model released on June 30, 2026: Priority Tier was missing. Every other tool and platform feature that Claude Sonnet 4.6 supported was present. The newer model, which also offered up to 128k output tokens and a 1M token context window, was Claude Sonnet 5 (`claude-sonnet-5`) on the Claude API.